**The URL and method for reading a Bundle's allowed and blocked hosts**

Tomasz is adding a request to his team's HTTP client collection. He wants to fetch the hosts that a Claude Tag Bundle allows or blocks, and he needs the exact method and address instead of a guess.

The operation is List Bundle Domains, a beta endpoint in the Claude API's organization group. It uses the `GET` method, the host is `https://api.anthropic.com`, and the path is:

```
GET /v1/organizations/claude_tag/bundles/{bundle_id}/domains
```

Note the underscore in `claude_tag` and the plural words `organizations`, `bundles` and `domains`. Tomasz replaces `{bundle_id}` with the identifier of his Bundle, which begins with `capp_`. With a sample identifier, the full URL is `https://api.anthropic.com/v1/organizations/claude_tag/bundles/capp_011CZkZjLP1cWxj5EtMmdgbq/domains`. The reply lists the entries newest first by `created_at`.